`/commercial-legal:customize`, a skill in Anthropic's claude-for-legal repository, gives Claude a fixed order for editing the commercial contracts practice profile. Claude is to show the current value, ask for the new value, explain what changes downstream, confirm with the user, and only then write the result to the config. One of the skill's guardrails, "One change at a time", tells Claude not to re-ask the whole cold-start interview that originally built the profile.